Model entitlements are a beta feature of Claude that Anthropic's Claude changelog announced on July 1, 2026. They let admins on Enterprise plans control model access for their team, deciding which models and effort levels are available. The changelog entry carried the headline "Enterprise admins can now control model access for their team" and was filed under the department "IT and admins" and the account type "Enterprise".